Data Collection (Commit) is step 2 of the tres-onboarding skill, part of the TRES Finance plugin for Claude Code. In this step Claude invokes the tres-data-collection-commit skill, which triggers on-chain data collection for the wallets uploaded in step 1. The commit may take some time, depending on how many wallets there are and on their history.